**Before I read the whole thing: what's the overall design of the Claude Cookbook's MongoDB Atlas pattern for Claude Managed Agents?**

The pattern has four parts:

- **Connect** through a credential-safe data path (host-side custom tool, self-hosted sandbox or self-hosted MCP), keeping the MongoDB secret on your side.
- **Retrieve** with pipeline builders for vector search (`$vectorSearch`), full-text search (`$search`), a hybrid of the two merged by reciprocal rank fusion, or RRF (`$rankFusion`), and graph traversal (`$graphLookup`).
- **Gate** risky decisions behind the native `requires_action` pause of Claude Managed Agents, where the session waits for a human's answer.
- **Persist** decisions, an append-only audit trail and AP2 receipts in the same cluster the agent retrieves from.

The worked example is a human-in-the-loop fraud-review agent.